**Q: After a config change, Claude Desktop forces a restart in one hour by default, right? Also, we push an MDM profile and serve config as well. Which wins for that window?**

One hour was the old default. For third-party (3P) deployments, Claude Desktop v1.46388.1 (2026-09-04) changed the default for `relaunchEnforcementHours`, the window before a required restart, from 1 hour to 24 hours. That release also made the key settable from device management.

As for precedence, a device-management profile that sets any app-behavior key takes precedence over a served value for this key. If your profile sets an app-behavior key, set `relaunchEnforcementHours` in the profile too.